A platform engineer at a logistics company built a small relay years ago that takes requests in a home-grown format and passes them to a model provider. Now the dispatch team wants the Claude desktop app, and he wonders whether the relay can serve it as is, at least for people who only chat and never write code.

It cannot. For Claude Desktop on 3P (third-party), the relay acts as the LLM gateway, and an LLM gateway must implement the Messages API. This requirement affects every session. Chat-only users are not exempt, because sessions in the Claude tab and the Code tab both run on Claude Code, which sends their requests to the gateway. He should add Messages API support, with streaming `POST /v1/messages` requests working, before rollout. If the gateway forwards to a provider with a different request format, such as Amazon Bedrock, that format mismatch is the place to start.